The Harness plugin for Claude lets a user hand operational requests to Claude in conversation. Its Claude marketplace listing gives four examples: shipping a build, tracing a failed deployment, toggling a feature flag, and checking cloud costs. According to the listing, Claude acts directly on Harness to carry these out, with "no tab switching required."